**Change request: point a Docker Compose install of self-hosted Claude Managed Agents at the company gateway**

**Summary.** Model calls from the self-hosted Claude Managed Agents server will go to a model gateway, a service that the company runs and that receives the server's model calls in place of the Claude API.

**Provider decision.** `inference.provider` stays at its default, `anthropic`. The gateway accepts the same requests as the Claude API and takes one long-lived credential, which is the case the default provider covers. Short-lived tokens, a credential in another header, or model IDs of the gateway's own would have required `inference.provider: gateway` with `inference.gateway.format: anthropic-messages`. None of those applies here.

**Edits to `.env`, made as one change.**

1. Set `ANTHROPIC_BASE_URL` to the gateway's address.
2. Set `ANTHROPIC_AUTH_TOKEN` to the credential that the gateway expects. `ANTHROPIC_API_KEY` is the other variable that can hold it.
3. Delete `ANTHROPIC_API_KEY`. If it stays beside the token, the server sends that key to the gateway instead.

**Gateway prerequisite.** Before the servers restart, the gateway must add no `cache_control` breakpoints to model calls. Zero is the allowance under the default provider, while the `gateway` provider allows at most one. Exceeding the allowance can make some turns fail.

**Apply.** A restart doesn't reread `.env`, so the change is applied with this command:

```bash
env -u ANTHROPIC_BASE_URL -u ANTHROPIC_API_KEY -u ANTHROPIC_AUTH_TOKEN docker compose up -d
```

**Risk.** Values in the operator's shell take priority over those in `.env`. The three variables therefore live in `.env` and not in the shell, and the `env -u` prefix above goes in front of every `docker compose` command, including later ones.